Fewer than roughly 15 operations is the threshold below which Anthropic's `build-mcp-server` skill advises giving every operation of an MCP server its own tool, such as `create_issue` or `add_comment`, each tightly described and typed. According to the skill, a single read of the tool list tells Claude exactly what it can do, no discovery round-trips are needed, and inputs are validated precisely by each tool's schema. The approach is a particularly good fit when tools ship interactive widgets (an MCP app), since a widget pairs naturally with one tool. The skill labels this design Pattern A, one tool per action.